**Q: I'm a product designer and I keep seeing something called "Design" among the Claude plugins. What is it supposed to be?**

Design is a plugin listed in the Claude Marketplace on claude.com, at https://claude.com/marketplace/plugins/design. Its listing describes the purpose as accelerating design workflows and sums up the range in one line: "From exploration to pixel-perfect specs." In other words, the plugin is presented as covering both early exploratory work and the precise specifications produced later on. The listing page has an "Add to Claude" button and shows sample prompts for tasks such as reviewing a mockup or writing interface copy.